# Questions Before Adapting the re:Invent 2025 React Scaffold

**What is it, and is it maintained?** `frontend-scaffold-template` is a React + TypeScript + Vite template in anthropics/riv2025-long-horizon-coding-agent-demo, the repository Anthropic built for its AWS re:Invent 2025 demo. By its README's description, the template is a minimal setup for running React in Vite, with HMR (hot module replacement) and some ESLint rules. The repository has been archived and is no longer maintained, and its top-level README advises treating adapted code as a starting point and not as a production-ready template.

**Which Vite plugin gives Fast Refresh?** Either of the two official plugins that the template README lists. Pick `@vitejs/plugin-react` for Babel, or `@vitejs/plugin-react-swc` for SWC.

**Can ESLint apply React-specific rules?** Yes, once two packages are installed: `eslint-plugin-react-x` for React rules and `eslint-plugin-react-dom` for React DOM rules. The template README shows this `eslint.config.js`:

```js
// eslint.config.js
import reactX from 'eslint-plugin-react-x'
import reactDom from 'eslint-plugin-react-dom'

export default tseslint.config([
  globalIgnores(['dist']),
  {
    files: ['**/*.{ts,tsx}'],
    extends: [
      // Other configs...
      // Enable lint rules for React
      reactX.configs['recommended-typescript'],
      // Enable lint rules for React DOM
      reactDom.configs.recommended,
    ],
    languageOptions: {
      parserOptions: {
        project: ['./tsconfig.node.json', './tsconfig.app.json'],
        tsconfigRootDir: import.meta.dirname,
      },
      // other options...
    },
  },
])
```

**What does this share with the type-aware configuration?** The README's type-aware example has the same frame, and only the `extends` entries and the imports differ. Both skip `dist` with `globalIgnores(['dist'])`, match `'**/*.{ts,tsx}'`, name `./tsconfig.node.json` and `./tsconfig.app.json` in `project`, and set `tsconfigRootDir` to `import.meta.dirname`.